**Code review: a teardown script for a research preview MCP tunnel**

A teammate has replaced a Claude Enterprise MCP tunnel marked "This is a beta tunnel" and submits this script to remove the old Kubernetes install:

```bash
kubectl -n mcp-tunnel scale deployment/mcp-tunnel --replicas=0
kubectl -n mcp-tunnel wait --for=delete pod --timeout=330s \
  -l app.kubernetes.io/instance=mcp-tunnel,app.kubernetes.io/component=gateway &&
  helm uninstall mcp-tunnel -n mcp-tunnel
```

**Comment 1: confirm the target.** The research preview's Helm chart, chart 2, is called `mcp-tunnel`, and `mcp-tunnel` is also the default install name. The replacement runs beside it as `mcp-tunnel-3`. These commands never mention `mcp-tunnel-3`, which is correct, because a removal command with that name would act on the new install. If the old install was given another name, substitute it throughout.

**Comment 2: know the images.** Chart 2 runs its proxy from `mcp-proxy` and includes no image for a tunnel client. The current release calls its proxy image `tunnel-gateway` and adds `tunnel-client`. Seeing either of those two names in the target install is a reason to stop and recheck which install you are removing.

**Comment 3: check the order.** Run this only after members have connected to the new connectors and an Owner has removed the old ones. Repeat it for every install of the old tunnel.

**Comment 4: adjust for the tool.** As written, the script suits Helm. On Argo CD, turn off automated sync first. On Argo CD or `kubectl apply`, drop `helm uninstall` and the `&&` before it. Once the pods are gone, delete the install's Application (Argo CD) or the resources in its manifests (`kubectl apply`).

**Comment 5: handle a timeout.** If the wait expires, look for a stuck pod with `kubectl -n mcp-tunnel get pods` before rerunning the commands.